16 MiB is the ceiling for exporting a Claude Doc or a Claude Sheet through the Compliance API endpoint `GET /v1/compliance/apps/code/artifacts/{artifact_id}/content`. An export above it should not be retried and fails as `422` with `document_too_large`. Exports also fail when no Word or .xlsx output can be made at all, as with a trashed Doc or Sheet, or a Doc lacking any text tab. Until the cause changes, repeating the request is useless; this case is `422` with `document_unavailable`.